**Briefing: where Zoom's Scribe documentation can mislead**

Scribe is Zoom's transcription service for files and storage. The Scribe skill, part of the partner-built Zoom plugin for Claude in the anthropics/knowledge-work-plugins repository, records ways in which Zoom's material can send a developer astray, and says when the skill's own content should be checked again.

*Positioning.* Scribe belongs under `AI Services`. A developer reading about related Zoom products may instead be steered to RTMS when the subject is live meeting streams, to Meeting SDK Linux bots for visible in-meeting capture, or to AI Companion and the REST APIs for summaries and transcripts generated by Zoom.

*Credential names.* The skill reports that Zoom's current docs disagree on what to call credentials. Quickstart code uses the variables `ZOOM_API_KEY` and `ZOOM_API_SECRET`. The Build-platform credentials page speaks of an `SDK key` and `SDK secret`, while the AI Services auth page has `API key` and `API secret`. In the skill's view this is a portal/documentation naming drift issue, and its advice is to hold off on production code changes until the current labels have been verified in the Zoom developer UI.

*Keeping the skill current.* A fresh review of the skill is due if the AI Services docs rename the Build/API credentials again. It is also due if the quickstart sample alters how it handles webhooks or uploads, or if the file `api-hub/ai-services/methods/endpoints.json` changes.